# Feasibility study: per-agent cost reporting on Claude Platform on AWS

**Question.** Can the beta Usage and Cost Analytics API tell us what each Claude Managed Agents agent or session costs, given that we run on Claude Platform on AWS in two regions?

**Finding 1: access works.** Both the usage endpoint and the cost endpoint are available. Calls use the Claude Platform on AWS base URL and authentication rather than an Admin API key. The calling identity needs the AWS IAM actions `ListAccountUsage` and `ListAccountCost`.

**Finding 2: the agent breakdown does not.** On this platform the Managed Agents dimensions `agent_id`, `environment_id`, `deployment_id` and `session_id` are `null` on every row. Three more dimensions behave the same way: `user_profile_id`, `claude_tag_category` and `claude_tag_user_id`. Grouping by any of these seven cannot separate one agent, session or user profile from another.

**Finding 3: one call is not the whole organization.** A request sees only the workspaces in the AWS region of the endpoint it is sent to. Our report needs a call to each of the two regional endpoints, with the results combined afterward.

**Finding 4: filter mistakes are silent.** An unknown workspace ID, an unknown API key ID or a misspelled `models[]` value raises no error and simply matches nothing. Engineers who remember the legacy Usage and Cost API should note the difference, since it returned an error for unknown API key or workspace IDs. A filter list holds at most 100 values.

**Recommendation.** Drop the per-agent requirement for this data feed, report by dimensions outside the seven listed above, and check filter values before sending them.